**Extended thinking: the manual mode**

Extended thinking is the manual thinking mode on Claude Platform, where thinking means Claude working through a problem in thinking blocks before writing its answer. The developer sets a fixed thinking token budget, `budget_tokens`, on each request. Adaptive thinking is the contrasting mode, in which Claude judges for every request whether to think and how much. Turning off thinking yields an answer with no up-front thinking, and that option exists only on the models that allow it.